**Two admins swapped the same kind of Claude Tag secret, one with a script and one in the browser. Why do their Activity Feed entries look different?**

The event depends on where the secret was replaced. The script called the Claude Tag API (beta, Claude Enterprise organizations only), so the feed recorded `ccr_agent_proxy_credential_updated`, and that Bundle credential kept its `id`. The admin who typed the secret into claude.ai triggered `ccr_agent_proxy_credential_rotated`, and that credential now has a new `id`. In the rotated event, `previous_credential_id` holds the old value and `credential_id` holds the new one. Most Claude Tag changes record identical events from either place, and replacing a secret is one of the exceptions. OAuth sign-ins and automatic renewals follow separate rules.